An engineering lead has been asked to ship AI features, but her staff are conventional application developers and none has trained a model. She asks whether she must hire specialists first. GitLab's experience is relevant. GitLab, which builds Claude-powered features into its platform for software development, deployment and security, found that Anthropic's developer tools let its team build those features efficiently. In Anthropic's customer story, GitLab Principal Engineer Jessie Young said, "The tooling Anthropic provides us is approachable for somebody who doesn't have a machine learning background." Young also gave a sense of scale: "Anthropic's developer tools and docs enable us to have dozens of people with more traditional software engineering backgrounds work on AI features."